Three services at a ferry operator paste in the same timetable-formatting prompt and tool list, nobody knows which copy is current, and dispatchers cannot redirect a job once it starts.

Claude Managed Agents (beta) addresses both complaints. An agent is a reusable, versioned configuration, and specific tools can be enabled for each agent. In the Python SDK:

```python
agent = client.beta.agents.create(
    name="Timetable Formatter",
    model="claude-opus-5-6",
    system="You format ferry timetables.",
    tools=[
        {
            "type": "agent_toolset_20260401",
            "configs": [{"name": "web_search", "enabled": False}],
        },
    ],
)
print(f"Agent ID: {agent.id}, version: {agent.version}")
```

Each service passes `agent=agent.id` to `client.beta.sessions.create`, which starts a session, a running instance of that agent. For the dispatchers, the session event stream lets the application handle events and steer the agent while it runs. The application reads events with `client.beta.sessions.events.stream` and sends them with `client.beta.sessions.events.send`.